**Q: I thought Claude Code always had to call `Read` on a file before `Edit`. I just watched it `cat` a file and edit it straight away. Is that allowed?**

Yes, since Claude Code 2.1.89 (April 1, 2026). That release changed the `Edit` tool to work on files viewed through the `Bash` tool with `sed -n` or `cat`, without requiring a separate `Read` call first. Those two commands are the ones named for the change.

The same version improved the Bash tool to warn when a formatter or linter command modifies files that were previously read. That warning was meant to prevent stale-edit errors, where an edit is based on file contents that have since changed.